After Claude Opus 5.5 requests a minutes-long build through a `tool_use` block, your application need not hold its reply. It launches the build and at once sends a `tool_result` block marked `status: "running"`. Claude may then make other calls or talk to the user, and eventually it waits or ends its turn. Once the build finishes, a further `tool_result` block carries the outcome, and Claude gives its answer. This exchange is how async tools operate on the Messages API for select Claude models.